**New to Claude Managed Agents here. I've got events coming through in TypeScript, but where is the text the agent actually wrote? I just want to print it.**

Look for events whose `type` is `agent.message`. The text isn't a single string on the event: `event.content` is a list of content blocks. Iterate over it, keep the blocks where `block.type === "text"`, and read `block.text` from each.

```typescript
const stream = await client.beta.sessions.events.stream(session.id);
// send your user.message here, after the stream is open

for await (const event of stream) {
  if (event.type === "agent.message") {
    for (const block of event.content) {
      if (block.type === "text") {
        process.stdout.write(block.text);
      }
    }
  }
}
```

That code uses the `beta` sessions API in `@anthropic-ai/sdk`. Tool activity arrives separately, in events such as `agent.tool_use` and `agent.custom_tool_use`.